**Q: I assumed a marketplace default only covers the plugins that are there on the day I set it, so I'd have to rerun the call every time someone adds one. Right?**

No, one call is enough. When you set a default with the Claude API's Update Plugin Marketplace endpoint (`POST /v1/organizations/plugin_marketplaces/{marketplace_id}`), each Plugin in that marketplace that has no setting of its own takes the default as its organization-wide setting. That includes Plugins added to the marketplace afterward. The default only reaches Plugins without their own setting. This applies to marketplaces your organization owns, not a member's personal one, and the Plugins API is offered to Claude Enterprise organizations only, excluding those with HIPAA readiness enabled.